To make sure the model credential still works, a developer of a car-wash chain's supply-reordering agent wrote a cron job that sends a one-word prompt every few minutes. It does the job, but each probe is a real model call, and it is one more script to maintain.

A self-hosted Claude Managed Agents server does a check of this kind itself when the Claude API is its inference provider, the service that answers its model calls. It asks the Claude API whether its credential for model calls is valid, once at startup and then every 60 seconds. Unlike the cron job's prompt, these checks run no inference. They also carry none of the three `anthropic-managed-agents-*` headers that hold session, agent, and environment IDs on model calls.

If 60 seconds is the wrong rhythm, the `health.check_interval` setting changes how often the check repeats.